**Q: I'm new to MCP events. Could someone show what the HTTP request looks like when an event argument has `x-mcp-header` on it?**

Here is the pattern from the MCP Events extension proposal (SEP-3415, created 2026-10-05). The server annotates a property in the event type's `inputSchema`, which describes the subscription arguments:

```jsonc
"inputSchema": {
  "type": "object",
  "properties": {
    "region": { "type": "string", "x-mcp-header": "Region" },
    "severity": { "type": "string" }
  }
}
```

A Streamable HTTP client that polls `incident.created` with the region `us-west1` sends:

```http
POST /mcp HTTP/1.1
Mcp-Method: events/poll
Mcp-Name: incident.created
Mcp-Param-Region: us-west1
```

`Mcp-Method` holds the JSON-RPC method, and `Mcp-Name` holds the event name. The annotation value `Region` supplies the suffix of `Mcp-Param-Region`, whose value comes from the `region` argument. Because `severity` is not annotated, it gets no header.